A consultant has gotten used to approving sign-in requests without reading them while Claude handles routine browser chores. Now she plans to let Claude work in her business banking account, and she assumes that a hidden password means no risk.

1Password for Claude reduces credential exposure, because 1Password fills logins on the page without showing them to Claude. Browser-based AI still carries risk, however. She should check each approval prompt so that she knows which credential Claude is requesting before it's used. If the item is wrong, she can swap in a different login or deny the request. Before working with sensitive accounts, she should review the Claude Help Center article "Use Claude in Chrome safely" (https://support.claude.com/en/articles/12902428).

The integration is in beta for paid plans (Pro, Max, Ultra, Team, Enterprise) on Claude Desktop for macOS and requires Claude in Chrome.